No inbound firewall rules are required to let Claude use a private Model Context Protocol (MCP) server, provided the connection begins on your side of the firewall. An MCP tunnel works this way: its connections originate inside your network. You can use tunnels with Claude Enterprise, or with Claude Platform once you have access to the research preview there.